**When an MCP tunnel verification error goes to Anthropic**

Only two cosign errors from verifying a Claude Enterprise MCP tunnel release have fixes you try yourself; any other error goes to your Anthropic account team. One of the two is `tuf refresh failed`. The other calls for confirming that your cosign is at version 3 or newer, that you pointed it at the public `us-docker.pkg.dev` address, and that the digest agrees with the MCP tunnel releases list, followed by a second verification. That error is `no signatures found`, and it also goes to the account team if it survives those checks.